**User methods on `IZoomVideoSDKSession`**

`IZoomVideoSDKSession` in the Zoom Video SDK for Linux returns users in three ways, as the Zoom plugin's video-sdk skill shows. `getMyself()` returns the current user. `getAllUsers()` returns every user, self included. `getRemoteUsers()` returns remote users only and leaves self out. The two list methods both return an `IVideoSDKVector<IZoomVideoSDKUser*>*`.

```cpp
IZoomVideoSDKUser* myself = session->getMyself();
IVideoSDKVector<IZoomVideoSDKUser*>* all = session->getAllUsers();
IVideoSDKVector<IZoomVideoSDKUser*>* remote = session->getRemoteUsers();
```